An Amazon Bedrock bearer token, which AWS calls an Amazon Bedrock API key, lets software call Claude without signing requests. One token works on `bedrock-mantle` and on `bedrock-runtime`. Each of those endpoints has a separate IAM action and a separate condition key, so a policy against long-term tokens contains two Deny statements, one for each endpoint. The policy has a limit: it prevents long-term tokens from being used, and generating them remains possible.